# Claude Tag and the earlier Claude in Slack: two models of identity

Claude Tag is the current version of Claude inside Slack. It takes the place of the earlier per-user Claude in Slack app, including Claude Code in Slack, and it does so in place. An organization keeps the Slack app it already installed, people keep typing `@Claude`, and no data is migrated. Two things are different: whom Claude acts as, and who configures it.

Under the earlier app, called Legacy in the admin settings, every person linked a personal claude.ai account. Claude then answered as that person and used that person's connectors, and setup was repeated by each user individually. Claude Tag, called New, has a single agent identity for the whole team, with org-level service credentials. An Owner sets it up once, and an admin decides what it can reach in each channel.

The way work persists changed along with the identity:

| | Legacy | New (Claude Tag) |
| :- | :- | :- |
| Sessions | Spawned for each request | One persistent session per thread, shared with the channel |
| Memory | None | Per-channel memory, plus workspace notes shared from public channels |
| Standing work | None | Routines and channel watching |

The shared identity has a boundary: it applies to channels. A one-to-one direct message with Claude still runs on the user's own claude.ai account, just as it did under the earlier app. People who linked an account before the switch keep that link, and it is what powers their DMs. An engineer who mentions `@Claude` in a team channel is working with the team's agent, while the same engineer in a one-to-one DM is working through a personal account.